**Bringing Jobber account context into Claude**

Someone who keeps business records in a Jobber account and wants Claude to work with that context can find a plugin for the purpose in the Claude marketplace. "Get answers and take action with context from your Jobber account" is how the listing sums it up, and the description opens with "Bring your Jobber business context into Claude." The plugin is named Jobber, and its page is claude.com/marketplace/plugins/jobber.